The quick draft in Anthropic's `k12-lesson-plan-creation` skill is built on Steps 2–3, never instead of them. Before sketching anything, Claude must run Step 2 (Ground in standards) in full, making every Learning Commons Knowledge Graph call exactly as written, and also run Step 3 (Build the lesson). A draft sketched without the Step 2 grounding is a critical failure, the same failure as skipping the Knowledge Graph on the full build. The draft is chat text only, and the documents are made at Step 5 once the teacher approves.